A reader of an Anthropic Cookbook should get working code for a specific task, meet the problem before the machinery, and see it from a builder's point of view. The reader should also learn why an approach works, pick up patterns that reach past the example, question outputs and notice limitations, and see the opening objectives revisited in the conclusion. These seven aims are the core principles of the cookbook-audit skill in anthropics/claude-cookbooks: practical focus, problem-first framing, builder's perspective, agency-building, transferable knowledge, critical thinking and learning contracts.